**Briefing: the Zoho Projects plugin in the Claude marketplace**

The Zoho Projects plugin appears in the Claude marketplace under the description "Zoho Projects MCP for Task & Project Automation". Its purpose is to let Claude control Zoho Projects data and task operations through MCP tools. MCP stands for Model Context Protocol, and each MCP tool in this plugin is a named operation that Claude can call.

**Scope.** The plugin supplies 24 tools, spread over five kinds of Zoho Projects objects:

| Object | Number of tools |
|---|---|
| Portals | 2 |
| Projects | 6 |
| Task lists | 6 |
| Tasks | 5 |
| Phases | 5 |

**Portals.** This is the smallest group, made up of `getAllPortals` and `getPortalDetails`. Both names begin with "get", and no portal tool among the 24 is named for creating or updating.

**Projects.** Six tools handle projects. Two of them retrieve information: `getAllProjects` and `getProjectDetails`. The pair `createProject` and `updateProject` makes and changes projects. The group ends with `trashProject` and `restoreProject`. Projects are the only one of the five object kinds with tools named for trashing and restoring, since the tools for task lists, tasks and phases are all named get, create or update.